**Once Claude has routed a ticket, which numbers show whether it actually gets solved quickly?**

Two metrics cover this. First-contact resolution rate is the percentage of support tickets resolved in the first interaction with the customer. Industry benchmarks typically run from 70 to 75 percent, and top performers reach 80 percent or higher. A high rate signals efficient routing and well-prepared support teams. Average handling time is how long a ticket takes to resolve from start to finish, and efficient routing can cut it significantly. Its benchmarks vary widely by industry and complexity, but many organizations aim for under 24 hours on non-critical issues. Both metrics apply even without an LLM.